**I'm new to this. My understanding is that CoDesign can build something from nothing if I describe it, even a short video. Have I got that right?**

You have. The CoDesign plugin in the Claude marketplace includes a skill named create, which is used when a user asks to create, generate or make a new design from a prompt. Its description names a deck or slides, a poster, a flyer, a social post and a business card as examples. Video is on the list as well, in the form of an animated post, a reel, or a clip with music or voiceover.